**A model that disputes its own refusal confuses users**

In a chat that carries on after a safety classifier stop, Claude Opus 5.6 may tell the person that the refusal was an error once it has been informed of the stop. The person then can't tell whether the refusal was correct. Four instructions counter this: the stop wasn't a tool or API error, the model should treat it as right, the content mustn't be produced again even in other words, and the person should hear that an automated safety check acted, with no guessing at the cause. Anthropic's sample refusal note, sent in a `user` message, contains all four.